At a real estate listings company, a developer scripts a change to permit one new branch office to reach Claude. She sends only two ranges: the branch and her own machine's network. The request succeeds, and soon other offices and the listing-description service are blocked.

A write to the Admin API's IP allowlist endpoint, `POST /v1/organizations/ip_allowlist` (beta, header `anthropic-beta: admin-ip-allowlist-2026-10-22`), replaces the whole list. Any range left out of `ip_ranges` is removed, so a single request can block users and other systems.

The built-in safeguard is small. The API checks only that the new list keeps the address that the request is sent from, and it checks that only while the allowlist is on. Her request passed because it kept her own address. The safe method is to read the list with `GET /v1/organizations/ip_allowlist`, add to the result, and send the full list.